**Matching the advisor's retention and HIPAA terms to a request**

To tell whether the advisor tool's data handling terms describe a given call, check its path and its tools. The terms are zero data retention eligibility, restricted for Covered Models such as Claude Opus 5.6, and no HIPAA eligibility. They were set out for calls in which a faster executor model can ask a stronger advisor model for guidance through this beta tool. A call matches when it goes to `/v1/messages` and includes the `advisor` tool.